**Configuring our identity provider for Linked billing and I see two places that want a JWT. Do they validate the audience the same way?**

They don't. Each destination has its own rule in Linked billing (Claude Platform OAuth, beta):

- **Federation, for the Claude API:** the JWT must carry your federation rule's audience. When the rule's audience is blank, the expected value is `https://api.anthropic.com`.
- **Client assertion, for `auth.claude.com`:** this JWT authenticates your app in calls such as the code exchange. It must have exactly one audience, the **Expected audience** shown on your app's **Client authentication** tab.

Note the word "exactly" in the second rule: a client assertion that lists a second audience doesn't meet it. Look up both values before you decide what tokens to request from your identity provider.